A museum's audio-guide team has uploaded exhibit descriptions for Claude for a year and now wants a complete printout of them. The developer starts sketching a `while` loop that requests one batch, remembers its place and asks for the next.

That loop is unnecessary. In the Python SDK, the result of the Files API call `client.files.list()` paginates by itself when iterated, so a plain `for` loop reaches every file on every page:

```python
for f in client.files.list():
    print(f"{f.id}: {f.filename} ({f.size_bytes} bytes)")
```

The result also has a `.data` attribute, but it contains the first page alone. It suits a case where one page is all that is wanted, and it would leave the museum's printout incomplete once the files span several pages. Listing is free. The call needs SDK 0.124.0 or later and is not available on Amazon Bedrock or Google Vertex AI.